Mei, an IT administrator at a market research firm, wants Claude to read pages from a supplier's website for the analysts. She added the site's host to a setting in Claude Desktop on third-party (3P), yet the fetches still fail from the office.

Claude Desktop on 3P has two independent network boundaries, and Mei changed only one of them:

- **Agent egress allowlist**: set by the `allowedEgressHosts` key, it controls what the agent's web-fetch and shell tools can reach.
- **Perimeter firewall**: run by the corporate network, it controls what the device can reach.

A host that `allowedEgressHosts` allows is still unreachable if the perimeter firewall blocks it. Mei keeps the supplier's host in `allowedEgressHosts` and asks the network team to allow the same host on the perimeter firewall. That firewall is also where the app's own hosts, such as `downloads.claude.ai`, must be allowed.